**Q: A colleague told me the Taplio plugin for Claude comes with four ready-made workflows. Is that right, and what are they?**

Your colleague has it right. Taplio's plugin, which lets you run a LinkedIn account by talking to Claude, has four guided workflows built in:

- **Post now** takes you from an idea to a queued draft in one exchange.
- **Performance debrief** covers what worked this month and what to do next.
- **Build a series** pulls inspiration from Taplio's database, which Taplio describes as holding 5M+ viral posts.
- **Plan your week** produces a full week of content, drafted and scheduled.

Taplio states that, whichever route you take, nothing reaches LinkedIn until you grant Claude permission to schedule or publish.